**`Use custom API key` in Claude Code's `/config`**

`Use custom API key` is an option under `/config` in Claude Code that enables the key held in the `ANTHROPIC_API_KEY` environment variable. Interactive sessions require a one-time approval before using that key. If the key was declined earlier, Claude Code ignores it and doesn't ask again, so the variable can be set, for instance to an LLM gateway key, and still have no effect. Turning the option on makes the session use the key.